**How to continue a Safety Case review when the message text is missing**

The Safety Cases API doesn't always return the text of a flagged message. These steps lead to other evidence while the Safety Case's 7-day response period runs.

**1. Rule out a temporary 404.** If this read returns 404 while other reads succeed, check the request against the limits on message reads and repeat it later. The error can clear.

**2. Detect an empty result.** A read can also come back without text. This Python function inspects the parsed JSON of a message read:

```python
def explain_missing_text(message):
    details = message["details"]
    if details["content"] is not None:
        return None
    reason = details["content_unavailable_reason"]["type"]
    if reason == "not_captured":
        return "No copy was stored."
    if reason == "stored_copy_unavailable":
        return "Anthropic can't return the stored copy."
    return reason
```

Don't rely on `details.model` here, because it can be `null` as well. For a read with no content, investigate with your own logs of message IDs.

**3. Look for a Transcript.** This step applies only when the workspace has a Case bucket. The Safety Case file records each Transcript's location in that bucket under `transcripts[].object_key`:

```python
keys = [t["object_key"] for t in safety_case_file["transcripts"]]
```

**4. Fall back to your logs.** When no Transcript exists for the message, your own logs are the remaining evidence.

**5. Respond on time.** Whether the evidence came from a Transcript or from logs, respond to the Safety Case within its 7 days.